A freight-booking platform sorts incoming shipment emails with Claude Haiku 4.5 and writes quotes with Claude Opus 5, both on the Claude API. A shipper wants the platform's team to review what safety monitoring finds. The developer worries that the sorting step would fall outside that arrangement and considers moving it to Opus.

Enterprise Frontier Safeguards (EFS) for customer traffic is the arrangement in question, with safety data in a bucket that the platform or its customer holds. It supports two Haiku models: Claude Haiku 5.5 and Claude Haiku 4.5. This holds on the Claude API and on Claude Models on Google Cloud (Anthropic managed), in beta on the Messages API.

Sorting can stay on `claude-haiku-4-5-20251001` or move to `claude-haiku-5-5`. Claude Opus 5 is supported on those platforms too, so neither step has to change once Anthropic approves the company to offer EFS.